**Getting the company's colors onto the slides**

Wen owns a catering business with a distinctive plum-and-gold logo. A freelancer designed it years ago, and Wen has no idea what the exact color values are. Her slides always end up in approximate shades that look slightly off next to her printed menus.

When she asks Claude for a presentation deck, she can upload the logo file, for example a JPEG. Claude extracts the brand colors from the image and uses them to keep the slides consistent with her company's visual identity.

She attaches the file and refers to it in her request:

```
Build a proposal deck for a corporate events client. Use our brand colors from the logo I'm uploading.
```

The first deck is a draft. If a color is used in a way she dislikes, she says so in the same conversation and Claude revises it.